Surface access in Claude Enterprise, meaning which places to use Claude (Claude chat, Claude Cowork, Claude Code and others) each group receives, rests on two main considerations. The first is whether the surface changes the group's daily work. The second is whether the rollout objective calls for holding the surface back. Holding back takes two forms: piloting Claude with one team before giving other members access, or waiting on a review before a particular group gets the surface.